**Confirming whether Claude can search the web in chat and Cowork**

The admin setting "Web search" decides whether Claude may search the web in two places, chat and Cowork, and it does not apply to Claude Code. Because the enforced state may differ from what is configured in the admin console, the Claude Compliance API offers the effective value through `GET /v1/compliance/organizations/{organization_id}/settings`. Look for the true-or-false setting called `web_search_enabled`.